Claude Opus 4.6 does not support prefilling assistant messages, the technique in which a request supplies the beginning of the assistant's reply for the model to continue. The model became available on February 5, 2026. At launch, Anthropic presented it as its most intelligent model for long-horizon work and for complex agentic tasks.